Most chats with a stage-lighting design agent on Claude Opus 5.5 survived a release that reworded one seldom-used tool, yet a few broke. The developer finds that every broken chat had already looked that tool up.

The tool is declared with `defer_loading`, which explains the split. Preserved thinking is the Claude API check that the `system` prompt, `tools` and earlier messages still match each replayed `thinking` block's `signature`. A `defer_loading` tool stays outside that comparison as long as nothing has named it. The exemption ends once a tool result, a tool-search result or a `tool_addition` names the tool.

In chats where the tool was never named, the new wording was ignored. Where a tool search had returned it, the definition was part of the comparison and the rewording counted as an edit. Once a conversation has named a deferred tool, its definition should be resent unchanged.